**Some rows in our effective spend limits export have a null name. I've been treating those as deleted accounts. Is that safe?**

It isn't, because a null has several possible causes. For a `user_actor` in the Claude API's List Effective Spend Limits response (`GET /v1/organizations/spend_limits/effective`, Claude Enterprise organizations only), `name` and `email_address` are both null when the account has been deleted and also when it is merely unavailable. The `name` field is additionally null for a user who has no name set.

The reliable signal is the `deleted` boolean, which is true only when the underlying account has been deleted. Base your deletion logic on `deleted`, and fall back to `user_id` as a label when the name or email address is missing.